**Output style (Claude Code)**

An output style is a configuration that changes the instructions Claude Code gives Claude, in order to set response behavior, tone, or format. It differs from CLAUDE.md, the Markdown file of persistent instructions you write for Claude. CLAUDE.md adds project context alongside Claude Code's default instructions, whereas a custom output style adds its own instructions and can leave out the default software engineering instructions.